**Questions and answers for a platform team adopting `market-researcher`**

The answers below concern the `market-researcher` managed-agent template, found under `managed-agent-cookbooks/market-researcher` in Anthropic's anthropics/financial-services repository.

*What has to be set before deployment?*
Three environment variables need to be exported: `ANTHROPIC_API_KEY`, `CAPIQ_MCP_URL` and `FACTSET_MCP_URL`. After that, the deploy script is run from the template's directory:

```bash
export ANTHROPIC_API_KEY=sk-ant-...
export CAPIQ_MCP_URL=... FACTSET_MCP_URL=...
../../scripts/deploy-managed-agent.sh market-researcher
```

*Which part of the agent holds the write tools?*
That role belongs to `note-writer`, which the template designates the Write-holder. Its tools are `Read`, `Write` and `Edit`.

*Does the Write-holder see third-party reports or query data services?*
No on both counts. The template treats third-party reports and issuer materials as untrusted, and `note-writer` does not touch untrusted documents. It also has no connectors.

*What happens when one company on the ideas shortlist needs a model?*
The ideas shortlist is the stage of the agent's pipeline that comes just before the research note. To model a single name surfaced there, the agent emits a `handoff_request` for `model-builder`.

*How does that request get delivered?*
Routing is done by `scripts/orchestrate.py`, which turns the `handoff_request` into a new steering event.